A bookkeeper newly hired at a token project has never linked an exchange to accounting software, and he wonders whether there is something to read before he hands over any keys. In the TRES Finance plugin for Claude Code, the tres-wallets-upload skill puts that reading in front of him twice.

Step EX-1, the opening of the skill's exchange flow, has Claude ask the user to review the Tres Finance Exchange Integration Guide before an exchange is connected. The guide is at https://help.tres.finance/article/integrating-your-exchange-accounts-with-tres-finance.

Step EX-3, where credentials are collected, shows the same link again before any values are requested, introduced with the words "Before connecting, review the guide". The bookkeeper therefore meets the link once when he is about to choose an exchange and a second time just before he is asked for his API key and secret.